After a merger, one engineer inherits four HR-onboarding helpers that call the Claude API, pinned to Sonnet 4.5, Sonnet 4, Sonnet 3.7 and Sonnet 3.5. She expects to research four separate upgrade targets.

One target covers them all, because Claude Sonnet 5.6 (`claude-sonnet-5-6`) is the suggested replacement in each case. Claude Sonnet 4 (4.0), Sonnet 3.7 and Sonnet 3.5 are retired, meaning no longer available, with dates of June 15, 2026, February 19, 2026 and October 28, 2025. Claude Sonnet 4.5 is retired on Anthropic-operated platforms, dated November 30, 2026, although Amazon Bedrock's `bedrock-runtime` still serves it.

The dates cover the Claude API, Claude Platform on AWS, Claude Models on Google Cloud (Anthropic managed) and Microsoft Foundry. Amazon Bedrock and Claude Models on Google Cloud (Google managed) set their own schedules.